**Only our executive assistants should be able to send mail and book meetings through Claude. How do I give just that team the write tools?**

For the remote Microsoft 365 connector in Claude Desktop on 3P, prepare two versions of the `m365` entry in `managedMcpServers`. One sets the write tools to `"blocked"` in `toolPolicy`, and the other omits those blocks. Use your device-management tool to deploy the unblocked entry to the assistants' devices and keep the blocked entry everywhere else.

That restricts devices, not accounts. The scopes approved in Microsoft Entra don't change, so anyone else could still write from a device without the block. Add an Entra control too: revoke the write scopes for the tenant, then grant them user by user. On FedRAMP or GovCloud deployments, contact your Anthropic representative about write actions.